Policy work shows up in four tool names on one Claude marketplace page. A policy is added under `action__ADD_POLICY` and a policy exception under `action__ADD_POLICY_EXCEPTION`, while approval is named in `action__APPROVE_POLICY_V2` and assignment to staff in `action__ASSIGN_POLICY_ACK_TO_EMPLOYEES`. These tools come from Sprinto, a plugin described as helping authorized organization users with policies alongside audits, controls, risks, vendors and evidence.